A monitoring administrator at a retailer pointed Claude Desktop at a collector address that accepts only gRPC and selected the matching transport. Some telemetry arrives, but the app's own events are absent.

Two managed configuration keys of Claude Desktop on 3P (third-party deployments) are involved. `otlpEndpoint` sets where OpenTelemetry logs and metrics are sent, and `otlpProtocol` sets the transport. When `otlpProtocol` is `grpc`, some exports, such as the app's own events, still go over HTTP to the same endpoint. For that reason, `grpc` is the right choice only if the collector also accepts OTLP/HTTP at that address.

His collector does not, so he should return `otlpProtocol` to the default, `http/protobuf`, and point `otlpEndpoint` at the collector's OTLP/HTTP receiver, usually port 4318.